# Incident retrospective: the model call that left no CloudTrail record

**Summary.** A nightly product-description job running on Claude Platform on AWS (Anthropic's Claude API, accessed through our AWS account) produced an unexpected result. The on-call engineer searched AWS CloudTrail for the inference call and found nothing, although a workspace change from the same night was listed.

**Cause.** CloudTrail sorts operations into Management events, which it logs by default, and Data events, which it logs only after data event logging is explicitly configured. Inference is a Data event, and we had never configured that logging. Batch, file, skill, model, user profile, and usage and cost report operations are Data events too, so they were equally absent.

**Second delay.** The job had saved only the `request-id` response header. That is the secondary ID, meant for Anthropic support. The primary ID is `x-amzn-requestid`, which CloudTrail indexes and which belongs in AWS tooling searches and AWS support cases.

**Points settled in the review.**

- CloudTrail for this platform is configured in our own AWS account.
- It can capture all requests that travel through the AWS gateway. Claude Console requests that reach Anthropic directly stay outside its view under any configuration.
- Enabling logging does not open our content to AWS or Anthropic beyond what billing and service operation require.

**Actions.**

1. Configure data event logging for inference, and budget for the additional CloudTrail charges it incurs.
2. Change the job to store both response headers for each call.
3. Label the two IDs by audience in the job's log output: AWS for `x-amzn-requestid`, Anthropic for `request-id`.